**Renamed environments: the change is logged, the text is not**

A reader of the Claude Compliance API activity feed can learn that an environment was renamed or given a new description, but cannot learn what the wording was before or after. The feed never records an environment's name or description for these changes. What `GET /v1/compliance/activities` shows is a marker in the `updates` array of the `environment_updated` activity: a `Name` object with `type` `name` for a rename, or a `Description` object with `type` `description` for an edited description.